False positive filtering in the Claude Code Security Reviewer (anthropics/claude-code-security-review) is the step that removes low-impact or false positive prone findings before results are posted on a pull request. Its behavior is not fixed: the filtering can be tuned as needed for a given project's security goals. The GitHub Action has an optional input, `false-positive-filtering-instructions`, which takes the path to a text file of custom filtering instructions and has no default.